**Did this request use the sandbox?**

Token totals such as 105 in and 239 out describe text processing on the Claude API, while time spent in the code execution sandbox is tracked on its own. To see code execution activity for a given response, look beyond `input_tokens` and `output_tokens` to the nested object beside them. In a `usage` value like the one below, that object is `server_tool_use`, and the path to read is `usage.server_tool_use.code_execution_requests`.

```json
{"input_tokens": 105, "output_tokens": 239, "server_tool_use": {"code_execution_requests": 1}}
```